**Claude Tag: Slack and Microsoft Teams**

Claude Tag is an Anthropic product that launched in Slack. Anthropic later announced a second platform for it, Microsoft Teams, under the headline "Claude Tag is coming to Microsoft Teams." The two platforms were at different stages when that announcement was made: the Slack launch had already happened, while the Teams version was described as on its way. The announcement appeared on the claude.com form page at https://claude.com/form/claude-tag-teams-waitlist.